Exact matching governs every hit in Claude's prompt cache, the store of prompt prefixes that the API can resume from. All text and images, from the start through the block marked with cache control, have to be 100 percent identical to what was cached. The requirement reaches as far as the order of keys inside `tool_use` content blocks. Some languages, Swift and Go for example, randomize key order during JSON conversion, and that reordering breaks caches.